Test rows in `trajectory/scores.tsv`, the file tracking each case's score across rounds of hill-climbing a Claude-powered app, are held-out signal. Letting their movement inform a change proposal leaks that signal. The file is therefore filtered to train rows only before focus cases are chosen. The prompt for the analyzer subagent, which proposes the changes, adds a second safeguard with this instruction:

```
Do not reference test cases.
```